Priya runs a small bakery and pays for online ads, but she finds the advertising dashboard hard to work through. She would rather say what she wants in ordinary sentences and have it apply to the account that is actually running her ads.

One option for her is a plugin in the Claude marketplace (claude.com/marketplace/plugins) called "OG for Google Ads: Manage, Audit & Report". Its listing opens with the sentence "Manage your live Google Ads account in plain words." The word "live" matters for Priya, because the plugin works with her real, running Google Ads account.

To get it, she opens the plugin's page at claude.com/marketplace/plugins/og-for-google-ads-manage-audit-report and uses the "Add to Claude" link there, which opens in a new tab. The plugin includes one item, named google-ads and described as "Google Ads with Opus Growth".